**Annotated plan: what a Claude latency search proposal says before anything runs**

Below are four lines from a sample proposal for a measured latency search, which compares many changes to a Claude API workload on an eval. Each has a note explaining it.

> Price: an estimated range, computed from the token counts in our logs.

The current Models Overview and Pricing documentation is fetched first. Nothing has run yet, so token counts come from logs or from the code, and the range is labeled an estimate.

> First measurement: one representative request shape, cold against cached, repeated.

Caching is settled ahead of the model, effort and thinking sweep. If kept, it joins the baseline (the current setup that candidates are compared with). A timing shows seconds only, so caching still meets the eval: where this search turned it on, the first pass carries one baseline without it.

> Fast mode: "not tried: above your cost limit", price taken from the Fast Mode documentation.

This entry is right only when fast mode has no route in. It becomes a fourth axis of the sweep if the cost limit per task admits it, if the user asked what it buys, or if savings such as a smaller model could keep total cost per task within the limit.

> If funds run short, we follow the fixed order and stop where they end.

After the final re-run is reserved, the remainder is spent on:

1. single-request, log and count routes, caching first
2. the quick first pass over model configurations
3. the first full pass of those still in
4. their later passes
5. changes measured alone on the eval, by expected saving
6. the combinations of changes